The log for a museum network's weekly Claude activity export contains a single word per run: "done". When a colleague asks what last week's run actually covered, the developer cannot answer.

The job reads list endpoints of the Compliance API on Claude Platform. These return neither a `total_count` field nor a checksum, so the job's own log is what attests that a run finished. Each entry should hold five values:

- the starting cursor, the opaque string that marks where the traversal began
- the terminal `last_id`, which marks where it ended
- the number of records exported
- the run timestamp
- the `request-id` of the final page

Cursor values must not be parsed, so write them to the log unchanged. On the Activity Feed, the final page is the response in which `has_more` is `false`.